**What problem is Anthropic's Claude Code review webinar meant to address?**

Reading capacity. Anthropic's webinar "How the Claude Code team does code review," scheduled for November 18, 2026, opens its description with one sentence: "When agents write the code, pull requests pile up faster than anyone can read them." A pull request is a proposed code change submitted for review before it is merged. In Anthropic's framing, once agents are the authors, those proposals arrive at a pace that readers cannot match. The session was announced as walking through Anthropic's response, which moved most of the reading to machines and focused human attention where the risk is.